A Claude Desktop problem report should contain four things: the desktop app version, your operating system, the exact error message, and relevant logs. The version requested is that of the desktop app; the copy of Claude Code that local Code tab sessions run has its own separate version number. Before logs go into a public issue, review them, because file paths and other environment details can appear in them.